When Anthropic can't use the IAM roles of an Enterprise Frontier Safeguards (EFS) S3 bucket built with Terraform, one possible cause is a wrong id: the setup expects the exact Anthropic organization id, and the AWS Organizations id is a different thing. That value goes in `organization_id`. The bucket's name has its own rule, which permits 3 to 63 characters:

```hcl
regex("^[a-z0-9][a-z0-9-]{1,61}[a-z0-9]$", var.bucket_name)
```

Whatever name you typed into the Claude Console, or handed to the company registering the bucket for you, is the one to pass as `bucket_name`.